An admin preparing to enable SSO or provisioning for a Claude organization has a Help Center article written for that moment, titled "Before you turn on single sign-on (SSO) or provisioning." Separate articles then explain setting up SSO and setting up provisioning. Questions about what roles allow, or about handling members and seats, are covered in two more articles. Together these make up the identity and access references that Claude Academy links for admins.